**Q: When a command from Claude's bash tool runs past my time limit, is it enough to stop waiting and move on to the next one?**

No. Your application owns the shell process behind the Claude API bash tool, so it has to clean up after a hang. Once the deadline passes, do three things in order:

1. Stop the shell along with every process the command started.
2. Restart the bash session.
3. Send Claude the timeout message as an error `tool_result`, the block that answers Claude's `tool_use` request, with `is_error` set to `true`.

A suitable message is `Error: command did not finish within 30 seconds`. The flag marks the tool call as failed, so the conversation records the timeout.